**Why an old month's project or tag totals can shift**

Running the same project report for a past month twice can give different splits. Usage dated before December 15, 2026 (UTC) that originally had no project may have gained one, switched to a different one, or gone to the no-project rows. Tag totals can change with it: moved usage takes the tag value that the destination project held at the time of the usage. The cause is that Claude Platform's Usage and Cost Analytics API can calculate a past month's split by project again. Project and project tag reports are in beta under `analytics-usage-cost-2026-08-24`.